**Troubleshooting: tool evaluation tasks pass but run slowly**

*Applies to:* reports from the Claude Cookbook "Tool evaluation" notebook (September 10, 2025), which runs a Python agent loop configured with `claude-sonnet-4-6`.

*Symptom.* Tasks show ✅ in the Correct field, yet Duration is tens of seconds. The notebook's sample report had three such cases with its `calculator` tool:

| Task | Correct | Calculator calls | Duration |
|---|---|---|---|
| Sphere surface area | ✅ | 7 | 20.41s |
| Population standard deviation | ✅ | 10 | 28.69s |
| pH of a solution | ✅ | 16 | 38.37s |

Accuracy alone would not reveal the inefficient tool behind these results.

*Check 1: is the tool slow to execute?* Open the task's Tool Calls field. It is a JSON object whose keys are tool names, shaped like `{"calculator": {"count": 7, "durations": [...]}}`, with one entry in `durations` for every call. In the sample report each entry was roughly 0.0001, for example `8.7738037109375e-05`. Against tasks of about 20 to 38 seconds, execution time was negligible, so a faster calculator would have changed very little.

*Check 2: is the agent calling it too often?* Look at `count`, then read the Summary and Feedback for failed attempts. In the sample report, the agent hit errors when it tried `round()`, `int()`, `sum()`, `std()`, the logarithms `log`, `log10` and `ln`, and `math` library functions, none of which the calculator supported.

*Next step.* When timings are tiny and counts are high, use the errors that the agent lists to decide which functions to add or to document as unavailable.